**Targeting Claude Code plugin settings at specific groups**

*Q: Which managed settings key limits a plugin to one team?*

None does. Claude Code's settings schema has no dedicated key for per-user or per-group targeting of plugins. Each group instead receives its own settings, by one of three routes:

* Deploy a separate managed settings file or MDM profile to that group's devices. When a device also has an organization-wide source, check which source applies.
* Define one policy per group in the Claude apps gateway.
* On an Enterprise plan, give each group its own server-managed configuration in the admin console.

With the last two, watch for merging: gateway policies' `extraKnownMarketplaces` maps don't merge with each other, and a group's server-managed configuration doesn't merge with the organization-wide one.